**When STS credentials expire on a Claude Tag connector**

Temporary AWS STS credentials run out on their own timetable, and a Claude Tag connector that stores them quits working at that moment. Getting it running again takes a fresh access key ID, secret access key, and session token, all three entered again. For that reason, a dedicated IAM user's long-lived credentials are the preferred choice, wherever you can use them, for a custom connector with the **AWS SigV4** credential type.